Memory store attachment in Claude Managed Agents depends on both the platform and the environment type.

| Platform | Cloud environment | Self-hosted environment |
| --- | --- | --- |
| Claude Platform on AWS | Can attach memory stores | Cannot attach memory stores |
| First-party Claude Managed Agents | Can attach memory stores | Can attach memory stores |

On Claude Platform on AWS, a self-hosted session that includes a memory store is rejected when it is created.